**Q: I've worked in computational chemistry for years. Am I correct that the point of the SandboxAQ plugin for Claude is that I can reach SandboxAQ's models by asking in plain language?**

Correct. The SandboxAQ plugin's listing in the Claude marketplace states that the company's Large Quantitative Models (LQMs), which pair physics-based simulation with machine learning, are now accessible through large language models. In the listing's words, "Researchers can access frontier scientific AI in natural language, moving faster from hypothesis to breakthrough." The language model is the way in, and the LQMs are what it gives access to. The claim about moving faster is the listing's own description of the benefit, offered in the context of drug discovery and materials innovation.